Two different problems share one Claude API error: sending too many requests and hitting a monthly spend cap. A batch script that fires calls too quickly runs into the first problem and may retry them. An application that has reached its monthly spend cap runs into the second and should not retry. In both situations the response is HTTP status 429 with the error type `rate_limit_error`.